**What GitHub permissions does PR Steward setup need? I have push access but I'm not an org owner.**

Push access covers only one of three requirements for PR Steward, the Claude feature that commits fixes to pull requests. You need the following access yourself, or help from someone who has it:

- **GitHub organization owner**, for installing the Claude GitHub App and linking it to your Claude organization.
- **Repository admin**, for adding branch rules. If the repository is private, a paid GitHub plan is required as well.
- **Push access to every repository you add**, held by the GitHub account that you connect to Claude.

In your case, ask an organization owner to handle the app and a repository admin to add the rules.